**Q: I've built a few agent workflows, so I'm curious: does the Brand Voice plugin push documents and call transcripts through the same analysis step?**

They take separate paths. In Tribe AI's Brand Voice plugin for Claude Cowork, the guideline-generation skill delegates each type to its own agent. Documents go to the document-analysis agent for heavy parsing, and what gets extracted is voice attributes, messaging themes, terminology, tone guidance and examples. Transcripts go to the conversation-analysis agent for pattern recognition, where the targets are implicit voice attributes, successful language patterns, tone by context and anti-patterns. A style guide PDF would therefore be handled by the document-analysis agent, while a Gong transcript would be handled by the conversation-analysis agent.